**One consistent brief for every hiring manager and recruiter**

Debrief meetings lose time when panelists go back through scorecards rather than discussing what is unresolved. Giving hiring managers and recruiters an identical brief shifts the meeting toward the open questions. In Claude Cowork, a team gets there by building its rubric, its convergence threshold and its humans-decide rule into a skill and passing that skill to teammates. The one to customize and share is `/recruiting-pipeline`, from the Human Resources plugin.